Tasks without the virtual machine are available in Claude Desktop 20.3155.0 or later, so users of Claude Desktop on third-party (3P) can run tasks on a device that can't run Claude's virtual machine. A task is Claude's work with files and tools on the device. Two limits apply. Claude can't run shell commands in the task, and it can't create Word, Excel, PowerPoint or PDF files, so it writes Markdown, HTML or CSV files instead.